**Q: I assume the real-matter check in the law-student cold-call-prep skill needs several red flags together before it stops a session. One dollar figure wouldn't do it, would it?**

One is enough. The real-matter check is the part of cold-call-prep (Law Student plugin, anthropics/claude-for-legal) that tells Claude to stop when a question sounds like an actual legal situation, and the skill says of its warning signs, "Any one of these is a trigger." The signs are:

- real names
- real addresses
- real dates
- specific dollar amounts
- phrases like "my landlord/boss/parent/friend"
- phrases like "I got a ticket/letter/notice"
- deadlines measured in days

A specific dollar amount alone therefore meets the test, as does a single mention of "my landlord."